A surf-school scheduling app has a script that downloads tide tables from a public web service and installs a small parsing library before it starts. It works on the developer's laptop and is about to be uploaded for Claude to run.

Uploaded as an Agent Skill, the script would execute in the code execution container, where neither step is possible. The container has no network access, so external API calls cannot be made, and packages cannot be installed at runtime; only the pre-installed ones are available. The app's own backend can fetch the tide data and include it in the Messages API request, and the script has to rely on pre-installed packages.

The environment is also isolated. Each request starts in a fresh container unless it specifies the ID of an existing container.